Luis's startup split its backend into two repositories, and the Claude job that audits the code each week still looks at only one. He also wants it to react to new pull requests. His first instinct is to delete the job and build a replacement.

An existing Claude Code cloud scheduled task (research preview) can be edited in place. On its detail page at claude.ai/code/routines, he opens the menu next to the task's name and selects **Edit**. The **Edit scheduled task** dialog lets him change the name, prompt, repositories, environment, connectors, or any trigger. He adds the second repository, clicks **+** in the **Trigger** row to add a GitHub event, and clicks **Save changes** to apply the edits. The repository he subscribes to needs the Claude GitHub App.

API token actions are the exception: they take effect immediately, without **Save changes**.